**read_doc_contents: an example document-reading tool**

`read_doc_contents` is an example Model Context Protocol (MCP) tool, written with version 1 of the MCP Python SDK, that returns a document's content as a string. It takes one argument, `doc_id`, and looks it up in `docs`, a dictionary that maps document IDs to content. An unknown ID raises a `ValueError`.

```python
from mcp.server.fastmcp import FastMCP
from pydantic import Field

mcp = FastMCP("DocumentMCP", log_level="ERROR")
docs = {"report.pdf": "The report details the state of a 20m condenser tower."}

@mcp.tool(
    name="read_doc_contents",
    description="Read the contents of a document and return it as a string."
)
def read_document(
    doc_id: str = Field(description="Id of the document to read")
):
    if doc_id not in docs:
        raise ValueError(f"Doc with id {doc_id} not found")

    return docs[doc_id]
```